Rate limit thresholds, required headers and field-level nullability, meaning which individual fields may be null, are the specific issues Anthropic says Claude highlights in an API specification. The request that surfaces them is for "integration risks ranked by likelihood," made after pasting in the documentation or by using web search. Anthropic offered this Claude.ai technique in its article of October 27, 2025, "How to integrate APIs seamlessly."